**Q: New to Claude Code here. There's a `.claude` folder in the project I just joined. What lives in it, and is it meant to be in version control?**

A project's `.claude` directory holds its Claude Code agents, hooks, skills and settings. All of these are version-controlled and reach the team through normal Git workflows, so seeing the folder in your repository is expected. Skills sit in `.claude/skills`, and custom subagents are markdown files in `.claude/agents`. Because you cloned the repo, you already have the skills your team committed there. When a colleague pushes an update to one of them, you get it the next time you pull.